**Q: We run a monorepo with a CLAUDE.md at the root and another inside a package. A coworker says Claude picks up the root file by itself when we work inside the package. True?**

Your coworker agrees with the claude-md-improver skill, part of the CLAUDE.md Management plugin in anthropics/claude-plugins-official. The skill notes: "Claude auto-discovers CLAUDE.md files in parent directories, making monorepo setups work automatically."

CLAUDE.md files supply project context to Claude Code. In the skill's layout, `./CLAUDE.md` holds the primary project context and `./packages/*/CLAUDE.md` holds module-level context in monorepos. The repository root is a parent directory of a package such as `./packages/api`, so by the skill's account the root file is discovered from there automatically.